**Q: I'm about to contribute to Anthropic's Rust SDK. I assume library code there isn't allowed to panic if the server sends back something odd or an environment variable is malformed. Is that correct?**

A: Yes. The CLAUDE.md contributor file in anthropics/anthropic-sdk-rust states that library code doesn't panic on what the API, the network or the environment gives it. Two more Rust error rules sit beside that one. An error message says what happened in lower case, without a full stop. And the `Debug` and `Display` output of a type never shows a credential, so formatting a value for a log or an error does not reveal a key or token.